Google Cloud (Anthropic managed) and Google Cloud (Google managed) are two separate provider options in Claude Code. The Anthropic-managed offering is selected with `CLAUDE_CODE_USE_ANTHROPIC_GOOGLE_CLOUD`, and it reaches the Anthropic-operated Claude API through your Google Cloud project. The Google-managed offering is selected with `CLAUDE_CODE_USE_VERTEX`. Google operates it as part of Google Cloud's Agent Platform, which was formerly called Vertex AI.